**`fallbacks` entries and the requested model**

`fallbacks` entries are each compared with the permitted fallback models of the model named in the original request. An entry's position doesn't change the test, and the entry before it plays no part. With Claude Fable 5.2 requested, for instance, every entry has to be `claude-fable-5-1`, `claude-opus-5` or `claude-opus-4-8`. Access matters as well: Claude Platform treats a model that you can't access as not permitted.